On-demand compaction (beta `compact-2026-09-04` on the Claude API) does not carry over an effort level that was set by an individual message inside the summarized range. After the `compaction` block replaces those messages, turns use the request's top-level `output_config.effort`. When that is unset, they use the model's default. This continues until a later message sets a level.